**First time using the Zoom Video SDK for Web. What do I call to get captions going, and how does it know what language I'm talking in?**

Call `startLiveTranscription()` to enable live transcription, and set the speaking language to tell the system what language you are speaking. Both methods belong to the transcription client, which you get from the SDK's `client` object after joining the session.

```javascript
import { LiveTranscriptionLanguage } from '@zoom/videosdk';

const transcriptionClient = client.getLiveTranscriptionClient();

await transcriptionClient.startLiveTranscription();

await transcriptionClient.setSpeakingLanguage(
  LiveTranscriptionLanguage.English
);
```

The Zoom plugin's live transcription guide, in Anthropic's knowledge-work-plugins repository, gives two prerequisites: live transcription must be enabled on your Zoom account, and the session must have the live transcription feature available. Its example also wraps the start call in `try`/`catch` and logs an error if starting fails.